A beekeeping-advice chatbot keeps one conversation open for a whole season, and its developer has just let the Claude Messages API summarize old turns automatically. Updating the project's README, she writes "ZDR and HIPAA: yes" on one line, assuming the two statuses always match.

They don't match here. The feature she turned on is threshold compaction, a beta capability in which the API summarizes older context once input tokens reach a set threshold. It is eligible for zero data retention (ZDR), and restrictions apply to Covered Models. It is not eligible for HIPAA.

Her README needs two separate lines: ZDR eligible, with the Covered Models restriction noted, and HIPAA not eligible. Both statuses concern `/v1/messages` requests that include `context_management`.